**Before I write a parser: what content is never in Claude Tag Activity Feed events, so that I don't go hunting for it?**

Three kinds of content are left out:

* **Secrets.** No credential event or rule event holds one.
* **Path text.** Those same events omit the text of a path prefix or path pattern. A rule event gives `path_pattern_count`, the number of patterns.
* **Bundle instructions.** `ccr_agent_proxy_profile_updated` lists `system_prompt_addendum` in `updated_fields` when the instructions change, without the wording itself.

For current path text, read the domain entry or the credential. A read-only credential's paths appear only in claude.ai. A "rule" here means a domain entry or the hosts and paths that get a Bundle credential. The Claude Tag API is a beta available only to Claude Enterprise organizations.